The combined instruction for Claude Opus 5 with thinking disabled is one short prompt passage that mitigates two artifacts together: tool calls written as visible text in place of a `tool_use` block, and internal XML tags leaking into the response. It is meant for integrations that must keep thinking off. The primary mitigation remains enabling thinking at a lower effort level.

```text
When you use a tool, you may say a brief sentence first. If no tool can express what the user asked for, say so instead of guessing. Do not include internal or system XML tags in your response.
```